A planning ticket at an energy-monitoring startup reads: "Get the monthly usage explainer onto the October 2026 revision of the Claude API." The explainer is a C# background job, and the developer who picks up the ticket needs a package number to put in the estimate.

The number is 13.0.0. That release of the Anthropic C# SDK (the `Anthropic` package on NuGet) is the first to use Claude API version `2026-10-21`. The SDK's requests use the API version that was current when its major version was released, so a job running on an earlier major version keeps using the API version from that earlier release.

The developer scopes the ticket as a major-version upgrade to 13.0.0 and follows the guide "Migrating to API version 2026-10-21". Because the package generally follows SemVer, in which major releases can include backward-incompatible changes, the estimate includes time to rebuild and test the job.